**Design note: evaluating a Claude RAG system in two parts**

*Context.* A retrieval augmented generation (RAG) system first retrieves chunks of documentation and then has Claude answer from them. This note records how the Claude Cookbook RAG guide (Python, published July 2, 2024) structures its evaluation.

*Principle.* Two things are evaluated, each on its own: the retrieval system and the end-to-end system. The guide describes keeping them separate as critical for RAG applications.

*Dataset.* The evaluation set has 100 samples, was generated synthetically, and is stored in `evaluation/docs_evaluation_dataset.json`. Every sample carries three parts:

- a question;
- the documentation chunks relevant to that question, which are what retrieval is expected to return;
- a correct answer.

That layout supports both measurements. The expected chunks give retrieval something to be compared with, and the correct answer does the same for the final output.

```python
with open("evaluation/docs_evaluation_dataset.json") as f:
    eval_data = json.load(f)
```

*Difficulty.* The set is relatively challenging. Certain questions can be answered correctly only by combining information from more than one chunk, so a system that loads a single chunk per question is insufficient.

*Consequence for retrieval.* The basic (Level 1) pipeline meets this requirement by requesting several chunks. Its `retrieve_base(query, db)` function searches the vector database `db` as follows:

```python
results = db.search(query, k=3)
```

Up to three chunks come back, and their `text` fields are concatenated into one context string that goes to Claude. The function returns the raw results alongside that string.